Searching Microsoft's documentation library, retrieving a whole page and locating example code in a chosen language are three separate jobs, and each has its own tool in one Claude plugin. Semantic search handles the library-wide lookup, full-page fetching returns a doc as markdown, and a dedicated code sample search offers language filtering. Together they make up the core tools of the Microsoft Docs plugin.